**Worked Example: Taking One Pilot from Shortlist to Review**

This hypothetical case applies Anthropic's Enterprise AI Transformation Guide to a company planning its first AI projects.

**Shortlisting.** The company has five ideas. The guide suggests one or two initial projects that show AI's value, build organizational capability and span different business functions, so the list has to shrink. The idea with the largest estimated payoff is a customer-facing assistant. It is set aside, because the guide says to prioritize projects where failure creates minimal business disruption and to avoid customer-facing applications and mission-critical processes at first, whatever their potential value. Two internal projects in different departments go ahead.

**Staffing.** Each project gets the four roles the guide names. A pilot lead owns the outcomes and coordinates across functions. Technical resources implement and troubleshoot. Business users contribute domain expertise and test real-world scenarios. Executive sponsors clear organizational barriers and maintain stakeholder alignment.

**A setback.** Connecting one project to a legacy system proves harder than planned, which matches the guide's observation that integration complexity frequently exceeds initial estimates. Staff move outputs into the old system by hand for now. The guide supports manual handoffs when necessary, with automation added as value is proven, since perfect integration shouldn't block initial learning.

**Review.** The post-mortem probes the technical topics the guide lists: system reliability, integration snags, data quality surprises, and infrastructure needs that became apparent only under real-world conditions. It also asks why some teams embraced the technology while others quietly resisted, and which practical barriers emerged.